**`/v1/organizations/external_keys` in the Claude API**

`/v1/organizations/external_keys` is the path under which the Claude API manages external key configs in the caller's organization. Four of its operations are:

```
POST   /v1/organizations/external_keys
GET    /v1/organizations/external_keys
GET    /v1/organizations/external_keys/{external_key_id}
DELETE /v1/organizations/external_keys/{external_key_id}
```

The `POST` creates an external key config owned by the caller's organization. The `GET` on the collection lists the organization's configs, and the `GET` with `external_key_id` retrieves a single config by ID. The `DELETE` deletes a config.